**Design note: OAuth for tunneled MCP servers when the auth server has an IP allowlist**

*Context.* We expose an internal MCP server to Claude through MCP Tunnels (private beta). The server requires OAuth as described in the MCP spec, because the tunnel and TLS layers protect only the transport, and OAuth still prevents unauthorized tool invocation if those layers are ever compromised. Our claude.ai organization should also enforce SSO: tunnel tokens are generated from the claude.ai Console, and SSO puts admin sessions under our identity provider's session controls.

*Problem.* Our auth server accepts traffic only from allowlisted source IPs. Claude's backend must reach it for discovery, client registration and token exchange, and we would rather not allowlist Anthropic's egress ranges.

*Decision.* We use the split-endpoint configuration. Backend-to-backend calls travel through the tunnel, while the browser-facing `/authorize` endpoint keeps its current hostname. Claude takes `authorization_endpoint` from the discovery metadata and redirects the user's browser to it, so Claude never has to reach that URL itself.

*Gateway route.* The MCP Gateway, which routes tunnel requests by subdomain, gains an `auth` entry in `mcp-gateway.yaml`:

```yaml
routes:
  mcp: http://your-mcp-server:8080
  auth: http://your-auth-server:8080
```

*Discovery metadata.* `/.well-known/oauth-authorization-server` on the auth server must return the following, where `authorization_endpoint` is the only value off the tunnel:

```json
{
  "issuer": "https://auth.<tunnel-id>.tunnel.anthropic.com",
  "authorization_endpoint": "https://<your-allowlisted-host>/authorize",
  "token_endpoint": "https://auth.<tunnel-id>.tunnel.anthropic.com/token",
  "registration_endpoint": "https://auth.<tunnel-id>.tunnel.anthropic.com/register",
  "code_challenge_methods_supported": ["S256"]
}
```

*MCP server.* Its `/.well-known/oauth-protected-resource` names the tunnel issuer:

```json
{
  "resource": "https://mcp.<tunnel-id>.tunnel.anthropic.com",
  "authorization_servers": [
    "https://auth.<tunnel-id>.tunnel.anthropic.com"
  ]
}
```